**Does the Zoom plugin for Claude have anything on in-meeting chat, or is it just about picking APIs?**

It goes further than picking APIs. The partner-built Zoom plugin, kept in the GitHub repository anthropics/knowledge-work-plugins, is a Claude plugin for planning, building and debugging Zoom integrations. Helping you choose the right Zoom surface is one part of its job, alongside shaping implementations and working through failures. For chat specifically, its meeting-sdk skill carries a Windows C++ example at `skills/meeting-sdk/windows/examples/chat.md`. That file, titled "Meeting Chat - Send and Receive Messages", shows how an app built on the Zoom Meeting SDK sends chat messages and receives them during a meeting.